**Someone on my team checks our dashboards by hand each morning. Can Claude Tag take that over, and how would I phrase it?**

Claude Tag can run scheduled jobs, called routines, in a Slack channel. The starter prompt for watching monitors is:

```text
every morning at 7, check the dashboards and post one line per service
```

It names the schedule (every morning at 7), the action (check the dashboards) and the shape of the post (one line per service). Change the time or the format to suit your team. Schedules are channel state and a teammate may already have created one, so check which routines exist in the channel before you add a duplicate.